An engineer planning a Windows app for remote guitar lessons has to decide how video will reach the screen. His needs are ordinary: the teacher's picture and the student's picture should each appear in a window.

For an application like this, the Zoom plugin's Windows video-rendering example, part of Anthropic's knowledge-work-plugins repository, points to the Canvas API of the Zoom Video SDK. The Canvas API lets the SDK render video directly to the application's window, and the example calls it the "recommended approach" for standard video applications. The app takes a user's canvas and passes it a window handle (`HWND`), an aspect setting and a resolution. For the local user's own video, the example's call looks like this:

```cpp
m_selfCanvas = myself->GetVideoCanvas();
if (m_selfCanvas) {
    ZoomVideoSDKErrors err = m_selfCanvas->subscribeWithView(
        m_selfVideoWindow,
        ZoomVideoSDKVideoAspect_PanAndScan,
        ZoomVideoSDKResolution_Auto
    );
}
```